**Q: I'm reviewing what our Managed Agents deployments hand to the sessions they create. Which attributes in the Terraform deployments listing show that?**

Three read-only attributes on each `items` entry of the Anthropic Terraform provider's `anthropic_beta_deployments` data source cover this. `initial_events` lists the events sent to each session immediately after creation. `resources` lists the resources attached to sessions created from the deployment. It echoes the input minus write-only credentials, so those credentials won't appear in the result. `vault_ids` is a list of strings identifying the vaults that supply stored credentials for those sessions.

You may also want `metadata`, a Map of String holding arbitrary key-value pairs, with a maximum of 16 pairs.